At each month's end, Bongani in finance asks the platform team how much was spent on Claude between two dates, and an engineer pieces the answer together by hand.

The cost report in the Claude apps gateway admin API replaces that work on gateway v2.1.317 or later. `GET /v1/organizations/analytics/cost` returns spend in USD cents for a range of up to 31 days, counted from the `starting_at` timestamp, which is required:

```bash
curl -sS -G https://claude-gateway.internal.example.com/v1/organizations/analytics/cost \
  -H "x-api-key: $GATEWAY_ADMIN_READ_KEY" \
  --data-urlencode "starting_at=$STARTING_AT" \
  --data-urlencode "ending_at=$ENDING_AT"
```

It also accepts `time_bucket_width`, `group_by[]`, `actor_ids[]`, `rbac_group_ids[]`, `order_by`, `order`, `limit`, and `page`. A quarter needs several calls because of the 31-day limit. The values of `actor_ids[]` and `page` travel in the query string, so a fronting proxy or load balancer captures them in its access logs. The gateway's amounts are estimates, and Bongani reconciles billing against the provider's usage reporting.